**Q: My assistant on the Claude API gets mostly easy messages, with a tough one now and then. Do I have to choose between fast and careful for the whole chat?**

You don't. Effort, which sets how thorough the model is, can change within a conversation. Run routine turns at low, and raise effort only for turns that need it by appending `{"role": "system", "content": [], "output_config": {"effort": "high"}}` to the history. This keeps the prompt cache, uses the beta `mid-conversation-output-config-2026-07-01`, and works on Claude 5.5 models with adaptive thinking, not with Haiku 5.5's thinking off or Sonnet 5.5's `between_tools`.

In production, something has to pick the hard turns, such as the task type or a classifier. Savings depend on your mix of routine and hard turns, so measure them on your own conversations.